"Always allow" is the saved logins mode that lets Claude sign in to a website without asking. To save a login in this mode, you confirm it's you by signing in to Claude again. Claude may still ask you to approve a sign-in, for example if your message doesn't name the site, on a new device, if you haven't signed in to Claude recently, or when a site splits sign-in across multiple pages. Saved logins are in beta, rolling out gradually on Pro, Max, and Ultra plans in the US.